**When one agent has to play conflicting roles**

Rigid rule-following suits compliance checking, and creative flexibility suits brainstorming. Empathy and patience suit customer support, while code review calls for being precise and critical. If a single agent must switch between behavioral modes that conflict like these, Anthropic says that separating the work into specialized agents, each with a tailored system prompt, gives more consistent results. Its January 23, 2026 article "Building multi-agent systems: When and how to use them" calls this approach system prompt specialization.